A chess coaching app has an `analyze_game` tool. Famous games come back from a cache instantly, while new games need minutes of engine time. The developer planned two tool definitions, one flagged as slow, and went looking for the flag.

No flag is needed. With async tools on the Claude Messages API, nothing in the tool's definition changes. A call is async when the application's first answer to it is a `tool_result` with `status: "running"`, so one definition covers both cases. A cached game gets an ordinary result. A new game gets this first:

```json
{ "type": "tool_result", "tool_use_id": "toolu_01", "content": "Engine analysis started.", "status": "running" }
```

The analysis follows later in another `tool_result` for `toolu_01`. The one addition to `tools` is a separate entry, the wait tool: `{ "type": "wait_20261101", "name": "wait" }`.